After her company bought a smaller competitor, a sales operations analyst inherited two customer databases. The original team works in HubSpot and the new team works in Zoho CRM. Leadership wants to see how sales performance compares and how it has moved over time.

The `crm-insights` skill, part of the Windsor.ai for CRM & Pipeline plugin in the Claude marketplace, is built for this kind of question. It does four things with CRM (customer relationship management) performance: it reports, ranks, compares and trends it. It works through Windsor.ai across six systems: HubSpot, Salesforce, Pipedrive, GoHighLevel, Zoho CRM and ActiveCampaign. Both of the analyst's systems are among the six. The skill is meant for use when the user asks about CRM data such as contacts and companies.